Sharing a deprecation notice doesn't mean sharing a replacement. On April 14, 2026, Anthropic told developers that two models would retire on the Claude API on June 15, 2026, and both did. For Claude Opus 4 the recommended successor is `claude-opus-4-8`. For the other model, code should move to `claude-sonnet-5-5`. The string to search for in that case is `claude-sonnet-4-20250514`, the ID of Claude Sonnet 4.